# Questions to settle before writing a first Agent Skill

**How much has to be built?**
One file is enough. An Agent Skill is a folder containing a `SKILL.md` file, and that file alone can be a working skill. A `roll-dice` skill that lets an agent roll dice with a random number generator fits in under 20 lines.

**Does a team that uses several agents need a version of the skill for each one?**
No. Agent Skills are an open format, so the same skill works in any compatible agent. VS Code with GitHub Copilot, Claude Code and OpenAI Codex are among the compatible agents. A skill that a developer first tries in VS Code is also a skill that works in Claude Code or OpenAI Codex.

**Where does the folder go in VS Code?**
By default, VS Code looks in `.agents/skills/`. Each skill gets a folder there, so `roll-dice` is created at this path relative to the project root:

```
.agents/skills/roll-dice/SKILL.md
```

**Can the folder be called anything?**
The folder name and the `name` field in the frontmatter of `SKILL.md` have to agree. The `name` is a short identifier for the skill and must match the folder, which is why a skill with `name: roll-dice` lives in a folder called `roll-dice`.

**Will every model behave the same way with the skill?**
It may not, because tool-use reliability varies across models. Some run a skill's commands consistently, while others may attempt to answer on their own. In VS Code's Copilot Chat, when the agent responds without running the skill's terminal command, the thing to try is a different model from the model dropdown.